**Can a long-standing account skip the work of keeping history unchanged?**

It can't count on that. A developer whose organization adopted Claude long ago may still see a request refused because a resent `thinking` block no longer matches the system prompt, tools or messages before it, for example on Claude Opus 5.6 or Claude Opus 5.5. Old and new accounts face identical repair work once it happens. The refusal is the Claude API's history-editing 400, recognizable by the sentence "The block is bound to a different conversation" after ``Invalid `signature` in `thinking` block``.